Priya is building a release-notes bot whose agent runs shell commands against the GitHub API. Her prototype writes the access token into the machine where the commands run, which means any command there could print it. She wants the calls to succeed without the real token sitting next to the agent.

Self-hosted Claude Managed Agents handles this with an environment variable credential. The sandbox, where the agent's commands run, holds only a placeholder for the secret. The egress gateway, a proxy named `cma-egress` between sandboxes and the internet, puts the real value into requests to the hosts that the credential lists.

Priya turns the gateway on, because her server accepts these credentials only then. She creates the credential with `networking` of type `limited` and `api.github.com` in `allowed_hosts`, a host that must also be on the server's `egress.allowed_hostnames` list. She sets `injection_location` to `{"header": true}`.